**Metrics for a Claude ticket classification system**

Key metrics for a ticket classification system built on Claude include 95th percentile response time and average cost per classification, according to reference answers in the evaluation set of the July 2024 Claude Cookbook guide "Retrieval augmented generation". One routing example in that set reported 89.01% accuracy, a 95th percentile response time of 1.61 seconds, and a cost of $0.0004 per request.